**SEP-2149: what an MCP group charter contains**

SEP-2149, the Final Model Context Protocol (MCP) proposal created 2025-01-15, has two parts: Part 1 holds governance rules for all groups, and Part 2 holds the charter template. A charter captures information specific to its group. The Part 1 rules apply automatically, so they do not need to be repeated there. Template sections marked "(WG only)" are required for Working Groups and optional for Interest Groups. The SEP remains a record of the design at acceptance, without subsequent changes.